Claude Code's `Request too large` error comes in a general form and in measured forms. When the request went directly to the Claude API and the API itself rejected it, Claude Code measures the conversation and words the message according to whether recovery can work. Through a proxy, gateway, or cloud provider, you get the general text:

```text
Request too large (max 32MB). Accumulated images and attachments in the conversation pushed the request over the limit. Run /compact, or double press esc to go back and remove attachments.
```